The same-run rule of `/claude-api latency-optimize`, a workflow in the claude-api skill, governs how before-and-after timings are gathered for a Claude API application. The current setup is timed beside the changed one in a single run, using identical tasks and one client. A figure recorded earlier never serves as the baseline. The reason is that traffic load and time of day both move latency, so a gap between separate runs may have nothing to do with the change.